Wei administers a retailer's Google Cloud project and is already logged in with `gcloud`. He needs to create somewhere for his agents' credentials and wonders where the project and workspace are supposed to go in the request.

On Google Cloud (Anthropic managed), Create a Vault from the Managed Agents beta puts both in the URL path, so the workspace ID is part of the address. A vault stores credentials that agents use during sessions. Authentication is a bearer token printed by `gcloud auth application-default print-access-token`:

```bash
curl https://claude.googleapis.com/v1/projects/$ANTHROPIC_GOOGLE_CLOUD_PROJECT/locations/global/workspaces/$ANTHROPIC_GOOGLE_CLOUD_WORKSPACE_ID/invoke/v1/vaults \
    -H 'Content-Type: application/json' \
    -H 'anthropic-version: 2026-10-21' \
    -H 'anthropic-beta: managed-agents-2026-04-01' \
    -H "Authorization: Bearer $(gcloud auth application-default print-access-token)" \
    -d '{
          "display_name": "Example vault",
          "metadata": {
            "environment": "production"
          }
        }'
```

Wei fills in `ANTHROPIC_GOOGLE_CLOUD_PROJECT` and `ANTHROPIC_GOOGLE_CLOUD_WORKSPACE_ID`; the example's path uses `locations/global` and ends in `/invoke/v1/vaults`.